`--config <key=value>` is a `claude plugin install` flag in Claude Code that sets a `userConfig` option declared in the plugin's manifest. Repeat it once for each option. A key written `<server>.<key>` has a different target: a setting that a bundled MCP server declares in its own `user_config`, for a bundle file shipped inside the plugin. The `<server>.<key>` form requires Claude Code v2.1.285 or later.

```bash
claude plugin install <plugin> --config <key=value> --config <key=value>
```